`--json` and `--timeout <minutes>` are flags of `claude ultrareview`, the Claude Code subcommand that runs the research preview ultrareview cloud review from CI or a script. `--json` replaces the formatted findings with the raw `bugs.json` payload. `--timeout <minutes>` sets the maximum number of minutes to wait for the review to finish, and its default is 45.

```bash
claude ultrareview 1234 --json --timeout 30
```